**Returning documents from tools and passing search results in Python**

Putting a document inside a tool result became supported in Anthropic's Python SDK on 2025-09-03, when release 0.66.0 added Documents in tool results. Representing search results as content blocks was supported earlier. That feature, named Search Result Content Blocks, first appeared on 2025-07-03 in release 0.57.0. Code that needs both capabilities depends on the later number, 0.66.0.